Someone who wants Claude to search their documents, open and read files, put new files into storage and analyze data kept in Google Drive can do so through a Claude marketplace listing. The short line summarizing it reads "Search, read, and upload files instantly." That listing is named Google Drive, and its address is claude.com/marketplace/plugins/google-drive.